**Scope and safety clauses of the Claude Opus 5.6 word-limit prompt**

Anthropic's sample word-limit prompt is system prompt text that keeps Claude Opus 5.6 within a strict word or character count. Its last two sentences say how long a limit lasts and when to break it:

```text
A limit given with one request covers only that reply, and one set for the whole conversation holds for later replies until the user asks for something longer. Go over a limit rather than leave out safety information.
```

Because of the final sentence, Claude Opus 5.6 can still exceed the limit when it needs room for safety information.